**Q: A Claude Tag channel setting names a `slack_workspace` as its source, but Get Slack Workspace returns 404 for that ID. Bug?**

That's expected when the setting was stored on a Slack Enterprise Grid, the group of workspaces under one company. In the Claude Tag API (beta, Claude Enterprise only), a channel can be stored under the Grid's Slack org ID, which starts with `E`. Such a channel inherits any settings that an owner stored on the Grid itself.

The setting's source names those as a `slack_workspace`, yet Get Slack Workspace returns `404` for that source's ID. The Grid isn't a resource of this API. Check the channel's `slack.workspace_id` for the Grid's ID, then look in claude.ai for those settings.